An operations manager at a legal-transcription service clicks through every page of the Claude Console, hunting for a button that exports the list of customers who qualify for Anthropic's safeguards program. She finds nothing and wonders whether her account is misconfigured.

Nothing is wrong with the account. The Claude Console has no download for the Enterprise Frontier Safeguards (EFS) eligibility list. A platform that offers EFS to its customers downloads the list with the API, using the latest version of the client SDK or the `ant` CLI if it follows the samples.

If the service can't use the API, it has another route. She can ask the Anthropic account team for the list and for each new version. The account team sends each one as a CSV file with that version's ID.